In `--documents` mode, Step 1 of the `/chronology` skill in Anthropic's claude-for-legal repository (litigation-legal plugin) lists three kinds of material. A production export or Bates set, located by the user as a directory or manifest, is read by Bates range and date. An eDiscovery MCP connector for Everlaw, Relativity, DISCO or Aurora, if available, is pulled by custodian and date range. Raw custodial mailboxes or drive exports are read too when the user provides them. Claude is told to prompt the user if coverage looks thin for a key custodian or date range.